An engineering manager named Hana gets an automated code review every morning, and each one is a long report that repeats the same issues from scratch. She would prefer one thorough report followed by brief updates, with some evidence that the tool remembers what it said before.

That rhythm is how the Claude Cookbook scheduled repository reviewer works. Built in Python on the Claude Agent SDK, it gives the repository a single full baseline review on its first run. Every run after that resumes the previous run's session, meaning it continues the earlier conversation and starts from the findings already reported. Hana then reads a short follow-up each cycle. The follow-up echoes the prior review's findings, which is the proof that the agent carried them forward and did not begin again from nothing.